**Q: We sell clothing in many sizes and colors, and prices vary by store. Does the `/scaffold-commerce-agent` interview account for that?**

It does, in the domain question, which also sets `domain_search_notes` and `domain_rules`. This commerce-builder command asks about the catalog's shape: whether anything is sold with options, how the platform models them (parent and child records, rows linked by a group key, or a product shell with variants), and the largest family's variant count. It asks whether a price depends on the request, such as dates, a store, or an account, and whether one item comes from several sellers. For a merchant agent it also asks which figures the platform cannot supply.

The default is no options, one price per item, and every figure available, so a catalog like yours should answer this question.